A consultancy that builds booking systems for yoga studios works in whatever language each client already uses. Its developer searches several repositories for the code that creates machine identities on Claude Platform, and a search for `service_accounts` misses most of it.

The accessor for Workload Identity Federation (WIF) service accounts, the non-human identities managed through the Admin API, follows each SDK's naming style:

- snake_case in Python, `client.organization.service_accounts`, and in Rust, `client.organization().service_accounts()`
- camelCase in TypeScript, `client.organization.serviceAccounts`, in Java, `client.organization().serviceAccounts()`, and in PHP, `$client->organization->serviceAccounts`
- PascalCase in C# and Go, `client.Organization.ServiceAccounts`

Java and Rust reach the accessor through method calls with parentheses, and PHP uses arrows. Searching for all three spellings finds every use. Whatever the language, these endpoints need an OAuth token with the `org:admin` scope and do not accept Admin API keys.